**Q: When I list the requesters of a connector, do I only get the open ones by default? And can I narrow it to a few specific people?**

There is no default to open requests. On List Connector Request Requesters, in the beta Connectors API for Claude Enterprise organizations, leaving out `status[]` returns requests of every status. To restrict it, pass `status[]` with any of `approved`, `denied` or `pending`. For requests that haven't been decided yet, use `pending`.

For specific people, use `actor_ids[]`. It takes user IDs, which begin with `user_`, and accepts at most 100 of them. The response then holds only those members' requests for the connector. Both filters are optional query parameters on `GET /v1/organizations/connector_requests/{directory_connector_id}/requesters`.